A board-game café's recommendation bot should remember what regulars enjoyed. Its developer is still choosing between `claude-haiku-4-5-20251001` and `claude-opus-5-5`, and asks whether the choice affects remembering and where the notes would live.

The Claude memory tool fits, and the model decision can wait, because the tool is available on every model through the Messages API. Storage is client-side: Claude requests operations on files under `/memories`, the application runs them on its own infrastructure, and the developer controls data retention.

On data handling, the tool is eligible for zero data retention, with restrictions applying to Covered Models, and it is eligible for HIPAA readiness. That eligibility applies to `/v1/messages` with the `memory` tool. The feature is stable on the Claude API, Amazon Bedrock, Claude Platform on AWS, Claude Models on Google Cloud and Microsoft Foundry.